Reviewing a junior colleague's Zoom client, Ingrid sees the "ready to receive" message sent on the data connection and wants to confirm the correct order and socket.

The manual RTMS WebSocket example in the Zoom plugin for Claude (`anthropics/knowledge-work-plugins`) lays out the sequence across the signaling (control) and media (data) WebSockets. When the signaling handshake response, `msg_type` 2, has `status_code` 0, the client connects to the URL at `msg.media_server.server_urls.all` and sends DATA_HAND_SHAKE_REQ, `msg_type` 3. When DATA_HAND_SHAKE_RESP, `msg_type` 4, comes back with `status_code` 0, the client sends CLIENT_READY_ACK, `msg_type` 7, with `rtms_stream_id`. That acknowledgment travels over signaling, not media:

```javascript
const signalingWs = signalingConnections.get(streamId);
if (signalingWs) {
  signalingWs.send(JSON.stringify({
    msg_type: 7,              // CLIENT_READY_ACK
    rtms_stream_id: streamId
  }));
}
```

Ingrid asks for the message to be moved to the signaling socket.